**Telemetry that shows a length where the message used to be**

Giulia debugs agent runs by reading OpenTelemetry events exported from Claude Code. She used to find the text that Claude sent to people in the `tool_input` field, but now those entries show only how long the text was.

Claude Code 2.1.332 (November 25, 2026) changed `tool_input` to show only the length of text sent through SendUserMessage or Cowork's message tool, two tools through which Claude sends text, unless response logging is on. To see the words again, Giulia turns response logging on:

```bash
OTEL_LOG_ASSISTANT_RESPONSES=1
```

The same release added an `assistant_response` event for text that Claude sends through those two tools. It too appears only when response logging is on, so with the variable set she can query that event for the messages.